**Custom classifiers in Claude Approvals**

A custom classifier is a question about a pull request that you write yourself and that a Claude model answers. Claude Approvals, which decides who has to approve a pull request from rules in your policy file, lets a rule depend on that answer. You don't have to merge a new classifier to learn how it responds: you can test it on past pull requests first and check its answers there. Claude Approvals is a public beta feature for organizations on Team and Enterprise plans.